**Calling `claude_tag.slack_channels.delete` from Python**

`client.beta.organization.claude_tag.slack_channels.delete` permanently removes a Slack channel from Claude Tag, given its `slch_` ID. It needs an Enterprise Admin API key in `ANTHROPIC_API_KEY`, and the Claude Tag API is a beta for Claude Enterprise organizations only.

```python
client = anthropic.Anthropic()

deleted = client.beta.organization.claude_tag.slack_channels.delete(
    "slch_011CZkZmRt4vNq8sHbYw2KdX"
)

print(deleted.slack_channel_id)
```

The result is a `slack_channel_deleted` object. Its `slack_channel_id` and `id` fields both contain the channel's ID, so this sample prints `slch_011CZkZmRt4vNq8sHbYw2KdX`.